**Timeline of a Zoom RTMS session and what can go wrong at each stage**

This sequence arranges advice from the RTMS troubleshooting guide of the partner-built Zoom Plugin for Claude (anthropics/knowledge-work-plugins) in the order that an app meets it.

**1. The webhook arrives.** The handler calls `res.status(200).send()` before anything else and then defers the work with `setImmediate(() => handleRTMSEvent(req.body))`. Awaiting heavy processing ahead of the 200 is the mistake to avoid, since Zoom retries during the wait.

**2. The RTMS started event is handled.** The app looks up `payload.rtms_stream_id` in `activeSessions`, a `Map` of streams that it has already joined (`const activeSessions = new Map()`). A known ID is ignored as a duplicate. An unknown ID is added with `activeSessions.set(streamId, Date.now())`, and the app then calls `connectToRTMS(payload)`.

**3. The handshake is signed.** The signature covers the message `clientId,meetingUuid,streamId`. If Zoom rejects it, four checks apply: the client ID is used rather than the app name, the client secret is the right one, the message has no extra spaces, and the output is hex instead of base64.

**4. The stream runs.** Heartbeat messages arrive with `msg_type` 12, and each needs a reply that echoes its timestamp:

```javascript
if (msg.msg_type === 12) {
  ws.send(JSON.stringify({
    msg_type: 13,
    timestamp: msg.timestamp
  }));
}
```

**5. About a minute passes.** An app that skips those replies sees its connection close at this point. The timeout is roughly 60 seconds for signaling and roughly 65 seconds for media.

**6. The RTMS stopped event is handled.** The app runs `activeSessions.delete(payload.rtms_stream_id)` to remove the stream from the map.